circuit-diagram-maker is one of the components of the Circuit Diagram Maker plugin in the Claude marketplace. Its description says to use it "when someone wants a circuit diagram, a schematic or a wiring diagram drawn". The examples given include a battery with a switch and an LED, resistors in series and in parallel, and circuits involving an Arduino, an ESP32 or a Raspberry Pi. The plugin's listing warns that its drawings are not tested or checked for safety.